**Reacting to background events without polling**

An agent on the TypeScript Agent SDK can have events pushed to Claude as they happen instead of checking repeatedly. Each text frame from a WebSocket becomes an event when `ws` is set, which needs Claude Code v2.1.195 or later. Each line that a script prints to stdout becomes an event when `command` is set. Supplying both or neither is not allowed; exactly one is required.

```typescript
const input: MonitorInput = {
  description: "Follow deploy events",
  timeout_ms: 600000,
  ws: { url: "wss://example.com/events" }
};
```

The built-in tool that does this is `Monitor`.